**Getting `TodoWrite` back in Claude Code**

`TodoWrite` is Claude Code's legacy tool for tracking tasks. A session that has task-tracking tools gets a different set unless told otherwise, namely the Task tools `TaskCreate`, `TaskUpdate`, `TaskGet`, and `TaskList`. To work with `TodoWrite` in place of those four, set the environment variable `CLAUDE_CODE_ENABLE_TASKS` to `0`. The choice matters only in sessions where task-tracking tools are present.

```json
{
  "env": {
    "CLAUDE_CODE_ENABLE_TASKS": "0"
  }
}
```